A facilities officer has two posts to write: a company-wide notice that the office is moving floors, and a light-hearted photo caption about the packing boxes. He is unsure how formal each should sound and how to order the notice. The slack-messaging skill, in the partner-built Slack plugin of anthropics/knowledge-work-plugins, advises matching tone to the Slack channel, and observes that `#general` is usually more formal than `#random`. The notice in `#general` would take the more formal voice, and the caption in `#random` can be looser.

For announcements, the skill gives a three-part structure: context, key info, call to action.

```
We're moving to the third floor.

Moving day is *Friday*.

*Please pack your desk by Thursday.*
```

The first line is the context, the second the key info, and the last the call to action.